Grace owns the Claude Enterprise organization at a cautious manufacturing firm. Engineers want Claude's code to fetch live data, while leadership prefers to move slowly.

Claude's code execution and file creation is most powerful with network access enabled, since Claude can then install new packages, pull in real-time data and interact with web services. For cautious organizations, Anthropic recommends a phased approach, which Team and Enterprise owners apply in **Organization settings > Capabilities**:

1. Start with network access off. This is the most secure configuration: code in Claude's sandbox can't communicate externally, though connectors and artifacts still can.
2. Enable package managers, which unlocks pip, npm and others for installing dependencies.
3. Add specific domains to an allowlist as business requirements call for them.

Grace can advance a step as her team builds confidence.